**Will an ID pasted from the browser work for tagging?**

It works for one kind of claude.ai project and not for the other. With a project in the new projects experience, the URL contains the `chan_` ID that tagging requests accept. With a classic project, the URL shows an ID that differs from the `claude_proj_` ID those requests need. The question comes up because a Claude Enterprise integration has to arrive with IDs in hand: the beta Admin API's project tag endpoints, which manage labels such as `cost_code`, offer no way to list an organization's projects.